`~/.ssh`, `~/.aws` and similar directories are credentials on disk, and they belong in any plan for isolating credentials from a local Model Context Protocol (MCP) server. Such a server runs as a process of your user account and can read what that account can read. What actually keeps these directories out of its reach is process isolation, for example running the server in a container that mounts only the directory it works on.